Finding out when an RBAC (role-based access control) Group was last changed, or when it first came to exist, is possible with the public beta Anthropic Terraform provider. The times are delivered as strings in RFC 3339 timestamp format on every entry of `items` in the `anthropic_beta_rbac_groups` data source. The time of the last update is in `updated_at`, and the creation time is in `created_at`.